### Wrapper script needs an allowlist

*"I'm wrapping Claude's `ant` command-line tool in a small shell helper and want to reject bad key names before they reach `ant profile set`. What should go in the allowlist?"*

Six names. `ant profile set` can write these keys to a profile, which is the named configuration the CLI keeps a sign-in under:

- `workspace_id`
- `base_url`
- `organization_id`
- `scope`
- `client_id`
- `console_url`

Your helper should give `workspace_id` extra handling. Writing it updates the profile config only, and credentials issued earlier keep their old workspace. Have the script remind the user to run `ant auth login` under that profile, which mints a token for the workspace they just set.